A charity's grant-writing assistant streams drafts to staff, and the finance lead wants output tokens logged per department. The developer's workaround sends each prompt a second time without streaming, purely to read the count, which doubles the calls and measures a different reply.

The streamed call already has the number. In the Claude TypeScript SDK, `finalMessage()` returns the complete message after the events have been processed, and that message carries `usage`:

```typescript
const stream = client.messages.stream({
  model: "claude-opus-5-6",
  max_tokens: 64000,
  messages: [{ role: "user", content: "Hello" }],
});

for await (const event of stream) {
  // Process events...
}

const finalMessage = await stream.finalMessage();
console.log(`Tokens used: ${finalMessage.usage.output_tokens}`);
```

The order is: open the stream with `client.messages.stream`, loop over it with `for await` to show the draft, await `stream.finalMessage()`, and read `finalMessage.usage.output_tokens`. One request supplies both the live text and the log entry.